**Which GUID belongs in the rule's audience**

Decode a v2.0 Microsoft Entra token requested for the Claude API and its `aud` claim holds the client ID of the audience app registration, the one app registration in the tenant that stands for the Claude API. That exact string, often shown as the placeholder `<APP_ID>`, is what Anthropic's federation rule must carry. It goes in `audience`, inside the rule's `match` object.

```json
{ "aud": "<APP_ID>", "ver": "2.0" }
```

```json
"match": { "audience": "<APP_ID>" }
```